**Seeing that Claude Desktop was pointed at another project, account or tenant**

An administrator's update to the Claude Desktop deployment configuration can switch which provider, project, account, tenant or client the members' apps rely on without touching any URL. The Compliance API activity feed (`GET /v1/compliance/activities`) reports such additions, changes and removals by setting path only, so a reader learns which setting moved but never its old or new value. The paths appear in the optional string array `identity_settings_changed` of the activity whose type is `claude_desktop_deployment_configuration_updated`.